Code with Claude is Anthropic's developer conference. It runs for a full day and is built for two groups, developers and founders. The program combines live workshops, demos of the latest capabilities, and 1:1 office hours, in which attendees meet individually with the teams behind Claude.